**Path parameters of Update Workspace Member**

`workspace_id` and `user_id` are the two path parameters of the Claude API's Update Workspace Member endpoint, which sets a new workspace role for a user. Both are strings. `workspace_id` is the ID of the Workspace, and `user_id` is the ID of the User. They appear in the URL in that order:

```
POST /v1/organizations/workspaces/{workspace_id}/members/{user_id}
```